**I've assumed that more than one Claude skill can be active on the same request. Is that true, or is it one skill at a time?**

Your assumption is correct, with a condition. Anthropic's guide "How to create Skills," dated November 19, 2025, says that multiple skills can activate simultaneously if they address different aspects of a complex task. Skills are custom instructions, each written in a `SKILL.md` file, that extend Claude's capabilities for specific tasks or domains. The guide explains that Claude evaluates skill descriptions against the request to determine relevance, so a complex request with several aspects can bring in a different skill for each of them.